# Contributing guide: getting the claude-api skill onto your machine

Contributors to this project use `claude-api`, an open-source Agent Skill that gives Claude reference material for the Messages API and for Claude Managed Agents (beta). Follow the part that matches your setup.

## You work in Claude Code

Skip installation, because Claude Code includes the skill. Opening a project that imports an Anthropic SDK activates it automatically, and so does asking Claude to help build something with the Claude API. To call it explicitly, type:

```text
/claude-api
```

## You work in another environment that supports Agent Skills

The skill's source lives on GitHub in the `anthropics/skills` repository. One `npx` command installs it, with the `--skill` flag naming `claude-api`:

```bash
npx skills add https://github.com/anthropics/skills --skill claude-api
```

## You want it as a Claude Code plugin

There are two routes. The conversational one is to give Claude Code this request:

```text
Install the claude-api plugin from the anthropics/skills plugin marketplace
```

The manual one takes two commands, the first adding the marketplace and the second installing the plugin:

```text
/plugin marketplace add anthropics/skills
/plugin install claude-api@anthropic-agent-skills
```

Watch the names when typing these by hand. The add command uses `anthropics/skills`, while the install command uses `anthropic-agent-skills` after the `@` sign.